**How does my MCP server say "I can't finish this yet, I need more from you"?**

*Midway through handling a request I need extra information from the client. Both fields on the result type look optional, so can I send one with neither? Targeting Model Context Protocol 2026-07-28.*

Send an `InputRequiredResult`, the result a server uses to indicate that additional input is needed before the request can be completed. Sending it with neither field is not allowed. `inputRequests` (a map of requests the client must fulfill) and `requestState` (a string) are each marked optional in the interface, but at least one of the two MUST be present. You can include `inputRequests` alone, `requestState` alone, or both. The `resultType` field is required as well; the schema's examples set it to `"input_required"`.